Nadia runs a language-tutoring bot for paying students, funded partly by the allowance from her Claude Ultra plan. Exam season is near, traffic will spike, and she fears the bot will go silent the moment that allowance hits zero.

What happens after the monthly API credits of a Max, Ultra, or Team plan run out depends on the linked Claude Console organization. If it has purchased credits or auto-reload, usage continues and draws from those. Nadia can buy credits or turn on auto-reload in the Console before the rush, and the bot keeps answering.

Organizations invoiced through Anthropic sales follow a different path: usage beyond the credits is billed as usual. An organization with no other credits is the case where API requests stop until the next monthly credits arrive.